# How to Ready a Build and Deployment Environment for `anthropic` Python SDK 1.x

Part of the move from the `anthropic` Python SDK 0.x to 1.x happens in manifests, CI files and deployment settings. Work through them in this order.

1. **Confirm that the release exists.** Run `pip index versions anthropic` and take the newest 1.x listed.
2. **Move the requirement.** Change the `anthropic` entry to 1.x, written in the pin style that the project already uses, and regenerate the lockfile (for example `uv.lock` or `poetry.lock`).
3. **Raise Python.** SDK 1.x needs Python 3.10 or later, so the project's declared floor and its CI matrix both rise to 3.10. Keep that edit as a separate hunk, since the project owner decides on it.
4. **Declare `httpx2` if your code imports it.** The SDK's HTTP layer is now `httpx2`, and any transport, auth flow or event hook exchanged with the SDK has to come from that package. A direct import calls for `httpx2>=2.0` in the manifest.
5. **Remove the aiohttp bridge package.** `httpx-aiohttp` is dropped in this upgrade.
6. **Check that Bedrock deployments supply a region.** `AnthropicBedrock()` and `AsyncAnthropicBedrock()` no longer warn and default to `us-east-1`; they raise `ValueError` at construction when none is found. The lookup order is `aws_region=`, then `AWS_REGION` / `AWS_DEFAULT_REGION`, then the boto3 session or `aws_profile`. Look in env files, Dockerfiles and deployment manifests, and do not guess a value. Streaming code that read `amazon-bedrock-invocationMetrics` frames stops receiving them.

```bash
pip uninstall httpx-aiohttp
python -c "import anthropic, httpx2; print(anthropic.__version__)"
```

The second command confirms that both packages import and prints the installed SDK version.